**We want very long outputs from Claude in our Java backend. Can I just set a big `maxTokens` and wait for the reply?**

Avoid a large `maxTokens` value unless you stream the response. Some networks drop connections that sit idle for a certain period, and then the request can fail or time out without you receiving any response from Anthropic. The Anthropic Java SDK does periodically ping the Claude API to keep the connection alive, which reduces the impact of those networks, but streaming is still the approach to consider for longer-running requests. Keep in mind too that a non-streaming request in this SDK times out after 10 minutes by default.